The anthropics/claude-code-security-review repository is released under the MIT License. It contains the Claude Code Security Reviewer, an AI-powered GitHub Action that uses Claude to analyze code changes in pull requests for security vulnerabilities. The README refers readers to the repository's `LICENSE` file for the details of the license.